**The total input token formula for cached Claude requests**

Total input tokens under Claude prompt caching are the sum of three fields in the API's usage response:

```text
total_input_tokens = cache_read_input_tokens + cache_creation_input_tokens + input_tokens
```

The first term counts tokens retrieved from the cache, and the second counts new tokens written to it. The third covers only uncached tokens after the last cache breakpoint, so it must not be read as the whole input. With a cached 200k-token document and a 50-token question, the values are 200,000, 0 and 50, totaling 200,050. Both cost and rate limit usage are understood through this breakdown.